The clean-data-xls skill in the financial-analysis plugin of Anthropic's anthropics/financial-services repository tells Claude to confirm with the user first whenever an operation is destructive. It names three such operations on spreadsheet data: removing duplicates, filling blanks and overwriting originals. The rule appears in the skill's final step, where fixes are applied.